Working alone on a trivia app, a developer wants fresh facts from the internet and has no wish to write or host lookup code.

Server tools on Claude Platform run on Anthropic's infrastructure and need no handler code in the application. The group consists of web search, web fetch, code execution, advisor, tool search and the MCP connector. With the Python SDK, web search takes one entry in `tools`:

```python
client = anthropic.Anthropic()
response = client.messages.create(
    model="claude-opus-5-6",
    max_tokens=4096,
    tools=[{"type": "web_search_20260209", "name": "web_search"}],
    messages=[{"role": "user", "content": "Who won the latest Tour de France?"}],
)
print(response.content)
```

The results come back directly. The exception is when Claude calls a server tool in the same group of parallel tool calls as a client tool, meaning one that your application runs. Server tools can also add usage-based charges, such as a charge per web search.